Claude in Chrome, the extension that adds Claude as a sidebar in Google Chrome, maintains context as the user moves between tabs and tasks. It acts as a browsing assistant that keeps track of the work when the user switches pages. Because of this, Claude in Chrome is well suited to pulling context from niche internal tools, CRMs or dashboards.